An independent architect sends out proposals and closes about 15% of them. A friend in another line of work closes far more, and she wonders if her number is poor. The growth-pulse skill in Anthropic's small-business plugin grades win rate in its funnel conversion view. The defaults are green at 20% or higher, yellow at 10% to 20%, and red below 10%, so her 15% shows as yellow.

That color comes with a caveat. The skill's thresholds file marks the green cutoff "confirm with owner," because win rate "varies enormously by industry." While a threshold still carries that mark, the first pulse, the report the skill produces, should open with a one-line note so the owner knows to correct it. The architect can then set a cutoff matching her actual targets.